# Timeline: Claude before, during and after a meeting

Several capabilities in Anthropic's article "More ways to work with Claude: Sheets, Whiteboards, and Interactive Connectors" apply to different stages of a call or meeting. Their release status at the time of the announcement varied.

**Before the call.** Sellers can prep for a call using a plugin with built-in skills. Anthropic named three providers of such plugins: Salesforce (beta), NetSuite and Workday (beta). The same group of plugins lets accountants analyze financial data and HR teams handle time off and expenses.

One customer quoted in the article prepares its CSMs (customer success managers) with data from HubSpot. In its words, "Live dashboards in Claude pull from HubSpot to show what matters for each call and which customers to reach out to next."

**During the meeting.** A team can lay out and organize its ideas together on Claude Whiteboards, a digital whiteboard that was available from the day of the announcement.

Claude Meetings, by contrast, was announced as coming soon. It will let users add Claude to a call, and Claude will take notes and update the documents the team is working on while the conversation takes place.

**Once the ideas are laid out.** A team that used Claude Whiteboards can ask Claude to summarize the findings.

**Within 30 minutes of the end.** The customer using HubSpot said that follow-up emails are drafted within 30 minutes of a call ending. It added that work that used to take hours every week now runs in the background.